A career coach offers several kinds of sessions. He wants to see everything he currently offers, inspect one session closely, revise another, and add a new mock interview, and he asks whether Claude has a tool for each step.

The Calendly listing in the Claude marketplace includes four tools for working with what Calendly calls Event Types:

```
event_types-list_event_types
event_types-get_event_type
event_types-update_event_type
event_types-create_event_type
```

Going by the names, they line up with his steps in order: list the Event Types, get a single one, update an existing one, and create a new one. All four start with the prefix `event_types-`. The listing states that users can create and update Event Types through simple conversations, so the coach adds Calendly to Claude and describes the mock interview session in his own words.